**Comments appearing under an unexpected username**

When Claude's comments on a pull request or issue show up under some other account, the cause is a `github_token` input in the workflow: the action authenticates with that token rather than with its own built-in method. Deleting the input fixes this, though workflows built on a custom GitHub App are the exception and keep it. With built-in authentication in effect, Claude Code Action (`anthropics/claude-code-action`) comments as claude[bot].